Working code has to come before review when someone proposes an official Model Context Protocol extension: one reference implementation or more in an official SDK is a MUST, so that the idea is known to be implementable. Prior discussion in a relevant working group is the weaker SHOULD. The final decision on inclusion as an Official Extension rests with the Core Maintainers. SEP-2133, the now-Final MCP proposal created 2025-01-21, applies these rules to SEPs of the Extensions Track type.